Becoming more full stack had grown a lot more accessible than it was even a year before, and DoorDash was encouraging a lot of its mobile engineers to try it. The push reflects a mindset in which people move fluidly across the codebase instead of each person having to be an expert in one domain. DoorDash co-founder Andy Fang described this change in how teams should work with AI when he spoke with Anthropic's Boris Cherny for Office Hours.